**`plugin.json` manifest fields**

The manifest of a Claude plugin, stored at `.claude-plugin/plugin.json`, identifies the plugin to every Claude app and to Anthropic's directory. All of them read six fields: `name`, `displayName`, `version`, `description`, `author`, and `license`. The `author` value is an object containing `name` and `url`. This manifest uses all six:

```json
{
  "name": "expense-reports",
  "displayName": "Expense Reports",
  "version": "1.0.0",
  "description": "File, track, and approve expense reports from a conversation, using your finance system's connector and your company's approval rules.",
  "author": { "name": "Example Corp", "url": "https://example.com" },
  "license": "MIT"
}
```